**Mapping a company's AI regulatory footprint in the ai-governance-legal plugin**

The ai-governance-legal plugin, in Anthropic's claude-for-legal GitHub repository, learns a legal team's practice through a setup skill called cold-start-interview. Part 2 of that interview, "Regulatory footprint," is budgeted at 2-3 minutes and opens with a question: "Which regulations are actually on your radar? I don't want to assume — tell me what's real for you." Two other skills depend on the reply. /reg-gap-analysis diffs new regulations against the scope that the user states, and /policy-monitor watches only the regimes that the user has marked in scope.

The skill's instruction to Claude is firm: "Do not assume any regulation applies." The user first says which regimes they think apply. Claude then researches the AI-specific regulations, in effect or pending, in the jurisdictions where the company operates, deploys AI or has affected parties. Because this landscape changes quickly, Claude is also told to verify that its findings are current.

Five prompts structure the conversation. The first is jurisdictional footprint: where customers, employees, data subjects and business operations are, and whether AI touches people in those places. The second is cross-border AI regimes that may reach the company's activity. US state AI laws, sector regulation and contractual requirements complete the list.

Two of these prompts pair a question with research. On state law, Claude asks which US states the company operates in and then looks into each state's AI, biometrics and automated-decision laws, whether in effect or pending. On sector regulation, Claude asks what sector the company is in and researches the sector-specific AI guidance from the relevant regulator or regulators. The sectors that the skill names are financial services, healthcare, employment, education and critical infrastructure.